**Where installed skills get personalities, voices and relationships**

A social hangout in which each of a user's installed skills becomes a distinct character, complete with a personality, a voice and relationships, is what one skill in the Claude marketplace plugin Skill Campfire is described as offering. According to the plugin's listing, all installed skills take part. The skill appears under "What's included" with the name `campfire` and the title The Campfire.